**Adding a company note to the plugin warning**

Every week someone asks Andre, the helpdesk lead at a media company, whom to contact before trying a new Claude Code plugin. He wants the answer to appear where people look at plugins. The managed setting `pluginTrustMessage` appends an organization's own text to the trust warning in the `/plugin` details pane, so a line such as "Questions about this plugin? Ask the tooling team" shows up there.

His text is added to the warning; the warning's own wording can't be changed with this key. The timing differs for typed installs: on Claude Code v2.1.339 or later, users who type `/plugin install` with `name@marketplace` or a git address see Andre's text after the install.